An operations engineer at a staffing agency has a client ID, a client secret and an account ID for a Zoom app, and her script cannot call the API until it turns those into a token. The webhook example in the Zoom plugin (anthropics/knowledge-work-plugins) shows the exchange.

The client ID and secret are joined with a colon, base64-encoded and sent in a Basic `Authorization` header. The grant type `account_credentials` and the account ID go in the URL, so the POST body is `null`:

```javascript
const credentials = Buffer.from(
  `${process.env.ZOOM_CLIENT_ID}:${process.env.ZOOM_CLIENT_SECRET}`
).toString('base64');

const response = await axios.post(
  `https://zoom.us/oauth/token?grant_type=account_credentials&account_id=${process.env.ZOOM_ACCOUNT_ID}`,
  null,
  { headers: { 'Authorization': `Basic ${credentials}` } }
);

return response.data.access_token;
```

She reads the token from `response.data.access_token` and uses it for later API calls.